A Claude Enterprise organization whose work lives in common tools often has no integration to build. Reviewing PRs, browsing repos, searching code and managing issues are handled by the GitHub connector. Referencing, searching and accessing Drive files in a conversation falls to the Google Drive connector. Outlook, OneDrive, Teams and other M365 services are reached through the Microsoft 365 connector. All three are Claude's pre-built connectors, which come ready to use, and those offered as web connectors run on Remote MCP (Model Context Protocol).